For interactive, iterative development, one approach is to give Claude a single prompt over and over until the job is finished. The repetition takes the form of a while-true loop, with task completion as its goal and an unchanged prompt as its input each time around. This approach is called the Ralph Wiggum technique, and the plugin in the Claude plugin marketplace that implements it is named Ralph Loop.